An analyst at a publishing house corrects her agent halfway through a conversation about sales figures, and together they take many exchanges to work out why a number looked off. The next day both lessons are gone, and an engineer has to edit the agent's instructions by hand. She asks whether other companies have escaped this chore.

Netflix is one example, according to Anthropic. Its agents use memory in Claude Managed Agents to carry context across sessions. That context includes insights that took multiple turns to uncover and corrections from a human mid-conversation, the two kinds of lesson the analyst keeps losing. Anthropic says this happens instead of manually updating prompts and skills. The memory layer, released in public beta, lets agents learn from every session and stores memories as files.